A price-monitoring agent scans supplier catalogs and sends Claude partial findings along the way. After one update Claude's reply is empty, and the app discards it. When the scan ends, the app overwrites the update, and the early findings vanish from the conversation.

With async tools on the Claude Messages API, a progress update is a later result that still has `status: "running"`. After a response is left out of `messages`, the new result goes in the last `user` message, which can hold one result per call. If that message has a progress update, replace it with a block containing both outputs and the new result's `status`, whether running or final. Otherwise the update's output is lost.

Words such as "so far" can stay, because the API tells Claude a late result's `status`. A merged running result looks like this:

```json
{ "type": "tool_result", "tool_use_id": "toolu_01", "status": "running", "content": "So far: supplier A, 3 price drops. Supplier B, 5 price drops." }
```